Samuel effectively runs a documentation area of the Model Context Protocol (MCP) project. Still, each finished change waits for someone else to merge it, and he hears about roadmap priorities secondhand.

The Maintainer role on the MCP Contributor Ladder matches the work he is doing. It requires at least 6 months as a Member and approval by Core Maintainers. Maintainers get merge rights in the areas they own, so Samuel could merge in his documentation area. They may sponsor Members, Maintainers and Specification Enhancement Proposals (SEPs), and they are included in roadmap and prioritization discussions.

Each Maintainer is also listed in `MAINTAINERS.md` in the `modelcontextprotocol/modelcontextprotocol` repository. The merge rights apply to owned areas. Administrative rights on all repositories come with the Core Maintainer and Lead Maintainer roles.